**Message threads at a glance: management, availability, cost**

Message threads, in beta on the Claude Messages API, come with no API for listing, reading, or deleting a thread. They can be used on four platforms: the Claude API, Claude Platform on AWS, Claude Models on Google Cloud (Anthropic managed), and Claude in Microsoft Foundry. Adding the `thread` parameter to a request has no effect on pricing, and rate limits remain as they are without it.